Under the email-sequence skill in Anthropic's Marketing plugin (knowledge-work-plugins repository), Claude is told to collect the sequence type, the goal and the audience, and to ask before proceeding if the user has not provided them. The goal is what the sequence should achieve, such as activating new users, converting leads to customers, reducing churn, driving event attendance or upselling to a higher tier. The audience input covers who receives the emails, what stage they are at, and segmentation details like role, industry, behavior triggers and lifecycle stage.